**Q: Our team has wired up plenty of integrations by hand. I assume we'll need a developer to write glue code before Claude can talk to nCino Mortgage through the nCino Mortgage Admin MCP plugin. Correct?**

That assumption is mistaken, going by the plugin's Claude marketplace listing. The listing states that nCino Mortgage Admin MCP "connects with no custom integration code." It presents this together with the plugin's foundation: it is built on the open Model Context Protocol, which is the MCP in the plugin's name. The marketplace page offers an "Add to Claude" link for the plugin, which is meant for administrators who manage nCino Mortgage users and org structure.